# Decision guide: handling each outcome of a List RBAC Roles call

A client of the Claude API's `GET /v1/organizations/rbac_roles` asks for the organization's RBAC (role-based access control) Roles. What it does next depends on the status and, for failures, on the field `error.details.error_code` in the response body, where this endpoint's own error codes are placed.

| Outcome | Meaning | What the client does |
|---|---|---|
| 200, `has_more` false | This page is the last | Use the roles in `data` |
| 200, `has_more` true | More roles remain | Send `next_page` as the `page` parameter |
| 400, `organization_type_not_supported` | The organization's type is not one the endpoint supports | Tell the user that the RBAC Roles API is for Claude Enterprise organizations only |
| 400, `parent_organization_required` | The organization belongs to no parent organization | Tell the user that the endpoint serves only organizations with a parent |
| Anything else | One of the general HTTP errors, which any method can return | Use the client's ordinary error handling |

Both named codes arrive with status 400, which is why the client branches on the code and not on the status. This Python function takes the parsed JSON body of a failed response:

```python
def explain(body):
    details = body.get("error", {}).get("details") or {}
    code = details.get("error_code")
    if code == "organization_type_not_supported":
        return "RBAC Roles are available to Claude Enterprise organizations only."
    if code == "parent_organization_required":
        return "This organization does not belong to a parent organization."
    return None
```

A return value of `None` means that neither endpoint-specific code was present, and the caller falls through to its handling of general HTTP errors.